A report needed for just one day of Claude requests can be uploaded with a lifetime of 86400 seconds, and the program can then log when that lifetime ends. With the Files API in Python, on Anthropic SDK 0.124.0 or newer and without any beta header, the duration goes in as `expires_in_seconds` and the expiry time comes back as `expires_at`. Here `client` is an `anthropic.Anthropic()` instance.

```python
from pathlib import Path

temporary = client.files.upload(file=Path("report.pdf"), expires_in_seconds=86400)
print(temporary.expires_at)
```